Anthropic's best practices for empty `end_turn` responses in the Claude Messages API number three. Never add text blocks immediately after tool results. Don't retry an empty response without modification. Use a continuation prompt, placed in a new user message as in this Python code, only as a last resort. Skip that prompt while an async tool call is still running, and follow the async tools procedure for empty responses.

```python
if response.stop_reason == "end_turn" and not response.content:
    messages.append({"role": "user", "content": "Please continue"})

    response = client.messages.create(
        model="claude-opus-5-6", max_tokens=1024, messages=messages
    )
```